**`user_consent_recorded` and `user_consent_revoked`**

`user_consent_recorded` is a Claude Compliance API activity type meaning that a user granted a consent for a specific entity, such as consumer health consent for an MCP (Model Context Protocol) server. `user_consent_revoked` means that a user revoked a consent previously granted for a specific entity. The `activity_types[]` filter of `GET /v1/compliance/activities` accepts both values.

```
GET /v1/compliance/activities?activity_types[]=user_consent_recorded
```